**The path of a request through a TypeScript upload server**

A request to `/mcp` on Anthropic's Express-based sample server for Claude file uploads, which uses the experimental `io.modelcontextprotocol/files` MCP extension, passes three stages. Host header and origin validation come first, using two functions from `@modelcontextprotocol/express` and the list `HOSTS`. Your own `signIn` token middleware follows. Last, `app.all` hands the request to a handler built from `makeServer`, the function that creates the low-level `Server`. That handler comes from `createMcpHandler` in `@modelcontextprotocol/server` 2.4.0, wrapped by `toNodeHandler` from `@modelcontextprotocol/node`.

```ts
const HOSTS = ["mcp.example.com"];
const handler = toNodeHandler(createMcpHandler(makeServer, { responseMode: "json" }));

const app = express();
app.use(hostHeaderValidation(HOSTS), originValidation(HOSTS));
app.use("/mcp", signIn);
app.all("/mcp", (req, res) => handler(req, res, req.body));
```